**Three options keep coming up for long chats with Claude: server-side compaction, SDK compaction and context editing. How do they rank?**

Start with server-side compaction. For most use cases on the Claude API, it is the primary strategy for managing context in long-running conversations. Client-side SDK compaction, which summarizes the history inside the SDK, is an alternative, but the server-side version is generally preferred over it. The context editing strategies, tool result clearing and thinking block clearing, serve narrower situations: choose them when you need finer control over precisely which content is cleared, such as dropping old tool results in a tool-heavy agent. Context editing is in beta and needs the header `context-management-2025-06-27`.